Before handing over his first shippable build, a freelance C++ contractor wants to control where the executable is written and what debug setting to use. His app embeds meetings with the Zoom Windows Meeting SDK, and he builds it in Visual Studio.

Two project settings cover this, according to the deployment guide in the Zoom plugin, which lives in Anthropic's knowledge-work-plugins GitHub repository. The location of the program is set under Linker → General → Output File, where he enters the `.exe` location he wants. The second setting applies to Release builds: under C/C++, Debug Information Format is set to `None`. The guide gives that value for Release builds specifically, so he changes it in the Release configuration. These instructions are based on Zoom Windows Meeting SDK v6.7.2.26830.